**Q: We pushed deny rules to Claude Code from the claude.ai admin console. How do I know they're actually in force for our developers?**

Ask one of your users to restart Claude Code and run `/permissions`. That command displays the user's effective permission rules, so you can confirm that the managed rules you defined are active.

The restart matters because of how delivery works. Server-managed settings, the central configuration available on Claude for Teams and Claude for Enterprise, reach Claude Code clients at their next startup or on the hourly polling cycle. Restarting first means the user doesn't have to wait for the next poll before checking the rules with `/permissions`.